Pricing is the title of the Claude Platform documentation page that carries the complete price list, and it includes batch discounts and prompt caching rates. It is found at platform.claude.com/docs/en/about-claude/pricing. For Claude Fable 5, figures of those kinds are a 50% Batch API discount on input and output, $12.50 per million tokens for a 5-minute cache write, $20 for a 1-hour cache write and $1 for a cache read. The price of a cache read differs by model, so that $1 figure should not be carried over to other models.